**Q: Which skills come with the Amazon Selling Partner plugin for Claude?**

The plugin's Claude marketplace listing shows six skills, each a named capability for one kind of seller task:

- `fba-inbound-management` guides sending inventory to Amazon's fulfillment network.
- `finance-month-end-closer` closes and reconciles a completed Amazon month.
- `invite-secondary-users` helps invite an account's secondary users to the plugin.
- `listing-buyability` diagnoses why a product listing isn't buyable.
- `listing-compliance` acts as a compliance gate before any listing write.
- `listing-issues` fixes problems that surface as reported issues on a listing.

The plugin, currently in beta, connects an Amazon Seller Central account to Claude.